**Which Beehiiv plugin component answers which question?**

The Beehiiv plugin, listed in the Claude marketplace for the beehiiv platform, includes draft-post, design-website, build-segment, brand-newsletter, automation-dropoff and audit-website. Three of these report something back about a publication's readers or its website, and this guide sorts them by the question being asked.

**"How is my welcome sequence performing?"** Choose automation-dropoff. It looks at a beehiiv automation, a welcome series being the listing's example, and finds the places where subscribers disengage or leave. It also explains why. The same component suits questions about the performance of automations other than a welcome sequence.

**"How many of my readers fit this description?"** Choose build-segment. Describe the audience in ordinary words, and it converts the description into a beehiiv subscriber segment, meaning a group of subscribers, then reports the number of readers matched. Counting is one of four uses in the listing, alongside finding, grouping and targeting subscribers.

**"Does my website have problems?"** Choose audit-website. The audit is scored and read-only. It covers six areas:

1. Internal links that are broken or disabled
2. Missing SEO fields
3. Navigation
4. Redirect chains
5. Alt text on images
6. Visibility to AI crawlers

When the question is about readers moving through an automation, automation-dropoff applies. A question about a set of subscribers calls for build-segment, and a question about the beehiiv website's links, fields and visibility calls for audit-website.